**Trying to hook Claude Enterprise up to our company login, but I can't configure it yet. What am I missing, and which protocols work?**

Most likely your domain isn't verified. Claude Enterprise doesn't let you configure single sign-on (SSO) until the organization's domain has been verified, so do that first. For protocols, it supports SAML 2.0 and OIDC (OpenID Connect).

The sequence to follow has three steps:

1. Verify your domain.
2. Configure SSO and test it with a small pilot group before any broad rollout.
3. Enforce SSO, meaning require it for all access, once you have validated the configuration.

Enforcement comes last, after the pilot group has shown that the setup works.